"We only need one GET in a loop, so why pull in the SDK?" asks the co-founder of an escape-room company. Their puzzle-hint agent runs on Claude Managed Agents, and he plans to read its session events in Python with `httpx`.

The SDK is the preferred route. `client.beta.sessions.events.list()` reads the paginated event list, and `client.beta.sessions.events.stream()` reads events in real time. Both handle timeout and retry sanely.

A hand-rolled loop takes on a subtle problem instead. Read timeouts in `httpx` and `requests` are per-chunk and reset whenever a byte arrives, so a trickling response can block the call indefinitely. Neither library has a total wall-clock timeout built in. He would have to track `time.monotonic()` and cancel overlong requests himself, which is more code than the one GET he had in mind.